**Q: There's a notification status callback in the Zoom Meeting SDK's auth interface that's wrapped in a WIN32 `#if`. Doesn't that make it optional for my Windows build?**

No, it is required on Windows. The callback is `onNotificationServiceStatus` in the `IAuthServiceEvent` interface, and it reports notification service status. It sits in an `#if defined(WIN32)` block because it is Windows-only, but the Zoom plugin's guide in Anthropic's `knowledge-work-plugins` repository states that it must be implemented on Windows. Declare it in your listener class like this:

```cpp
#if defined(WIN32)
    void onNotificationServiceStatus(SDKNotificationServiceStatus status, SDKNotificationServiceError error) override;
#endif
```

Omitting it produces `error C2259`, "cannot instantiate abstract class".